Is a given accuracy score good enough to ship, and is the cost per ticket acceptable? The raw output of a Claude ticket-routing test run cannot answer either question unless there is something to compare it against. With agreed reference points, a team can judge competing methods on impartial evidence, do so across many tickets, and see what it might need to change to meet its requirements. Those reference points are the evaluation's thresholds and benchmarks.